`MessageContentParam` and `BetaMessageContentParam` are the names of the message content classes in the Claude API PHP SDK for API version `2026-10-21`. They replace names that were nested under the message class. The types used by the PHPStan static analyzer take the new name too, so annotations need the same edit as the code:

| Old name | New name |
| --- | --- |
| `MessageParam\Content` | `MessageContentParam` |
| `BetaMessageParam\Content` | `BetaMessageContentParam` |
| `ContentShape` | `MessageContentParamShape` |